An operations engineer inherits a colleague's meeting bot and has to compile and launch it on a fresh Linux machine. The project is named ZoomVideoSDKBot and uses the Zoom Video SDK for Linux.

The Zoom plugin's video-sdk/linux skill gives the sequence. First, `cmake -B build` generates the build files, and `make` compiles them inside the build directory. The program is then run from the bin directory, after the SDK library folder, `../src/lib/zoom_video_sdk`, has been appended to the `LD_LIBRARY_PATH` environment variable:

```bash
cmake -B build
cd build && make

# Run from bin directory
cd bin
export LD_LIBRARY_PATH=$LD_LIBRARY_PATH:../src/lib/zoom_video_sdk
./ZoomVideoSDKBot
```

The `export` line comes before the launch and keeps the variable's existing value. The added path is relative, written for use from the bin directory.